Each new hire who joins the permitting office's organization in Claude for Government says the same thing on day one: they can't send Claude a message. Jamal, the organization owner, wants to know why and who can stop it from recurring.

He checks **Settings > Readiness** in the organization admin portal, where the Readiness page lists what the organization still needs before members can use Claude. **Allocate seats** is unfinished, which means that new members arrive without a seat and cannot send messages. This check is cleared by his tenant administrator or by the organization that manages his billing account, so Jamal sends his request to one of them. It differs from **Assign seat tiers to members**, which an organization owner handles personally on the Users page when a seat is free.